A month before launch, the developer of a home-repair advice app is choosing log columns and wonders what would later tie a message flagged by Anthropic to a particular account. The app's organization uses Enterprise Frontier Safeguards (beta), whose Safety Cases list the ID of each flagged message and where to find its Transcript.

Two practices help. Anthropic recommends logging the `id` of every Messages API response, which looks like `msg_...`, together with your own user ID, so that a message ID in a Safety Case can be looked up directly. You can also set `metadata.user_id` to an opaque ID, and that value comes back in the Transcript.

Adding the log column now often makes more sense than waiting for a first Safety Case, because the logs cover only requests made after logging begins.